An `ant apply` project (`ant` CLI 1.30.0 or later) gives each kind of Claude API resource its own directory: `agents/`, `environments/`, `memory_stores/`, `deployments/` and `vaults/`, plus `skills/` by convention. Files in `vaults/` need CLI 1.34.0 or later. The argument to the command sets the scope:

```bash
ant apply agents/summarizer.md
ant apply .
```

The first form applies a single file. The second applies the whole directory, after which the lockfile `claude-lock.json` has an entry for every file in the project.